**We'd much rather keep our agent's skills next to our code than upload them separately. Can Claude Managed Agents pick them up from Git?**

Yes, from a GitHub repository. Skills are reusable, filesystem-based packages of expertise, and Managed Agents can load them from your codebase. Mount the repository on the session through the `github_repository` resource. At session start, the platform scans the `.claude/skills` directory at the repository's root, and every skill it finds becomes available to the agent.

A skill might live at `.claude/skills/code-review/SKILL.md`, for example. This route is an alternative to attaching skills through the agent's `skills` array. It needs a cloud sandbox, since self-hosted sandboxes don't support `github_repository` resources.